Oskar administers Salesforce for a software company, and the events team wants to connect Claude. His question is practical: will this create a second set of event data that he has to keep in sync with the first?

Blackthorn says it will not. With Blackthorn Forge MCP, its MCP server that lets Claude operate Blackthorn Events, Salesforce stays the system of record, meaning the authoritative home of the data. According to Blackthorn, reads and writes go through standard Salesforce APIs into the Blackthorn-managed objects that the team already uses. The company states that there is no shadow database and no bulk copy of CRM data.

By that account, when a planner asks Claude to update a session or look up an attendee, the request acts on the same Salesforce records that Oskar already maintains.